**Q: My drug is investigational and I don't have an IND number to hand. Does that mean the clinical-trial-protocol skill can't fill in the drug identification part?**

No, the IND number is included only if known. In the clinical-trial-protocol skill from Anthropic's anthropics/healthcare repository, Section 6.1 describes an investigational product as "Investigational drug, IND number [if known], IND application [submitted/approved]". For an FDA-approved drug or biologic, it lists the approved indications and approval date instead.

Identification also includes the generic name, the trade name if applicable, and the manufacturer's name and location. Formulation details follow: dosage form (tablet, capsule, injection, infusion and so on), available strengths, active ingredients, excipients (the inactive ingredients), appearance and packaging.